Google Cloud IAM, the system through which roles are granted on a Google Cloud project, decides who can open the Claude Console in Claude Models on Google Cloud (Anthropic managed). The product has three predefined roles: `roles/claude.viewer`, `roles/claude.user` and `roles/claude.admin`. Only `roles/claude.admin`, held on the project, allows opening the Claude Console. A person whose sole grant is `roles/claude.viewer` or `roles/claude.user` can't open it.